notion-meeting-intelligence is a meeting preparation skill that comes with the Notion Memory plugin in the Claude marketplace. The plugin's listing says that it prepares meeting materials by gathering context from Notion and enriching that context with Claude research. It produces two documents, an internal pre-read and an external agenda, and both of them are saved to Notion.